`silent` is the assignment mechanism that the integration-management skill, part of Anthropic's claude-for-legal corporate-legal plugin, assigns to a contract containing no assignment clause. In that case assignment defaults to governing law. The skill tells Claude to research the governing-law default for contract assignment and cite the controlling rule. The contract is placed in Tier 2 of the skill's four-tier post-closing scheme and flagged for attorney review.